**Once /math-proof:siege reaches round MIN_ROUNDS, what does the judge need before it can stop?**

From round MIN_ROUNDS on, the judge in the math-proof plugin's `siege` skill may conclude whenever the material in hand fully establishes the [GOAL] claim, the run's headline statement in the ledger. One exception applies: if a complete written proof has been certified by fewer than two verify queries (worker tasks that check the proof line by line), one audit wave runs first, and then the judge concludes. In the same step that composes those verify queries, the judge must already record the goal as settled, written "PROVED: [GOAL] …" or "REFUTED: [GOAL] …" with nothing between the status word and the tag. Pending certification gets no mark of its own, since [AUDIT] lines record certification.